The vendor-ai-review skill in Anthropic's claude-for-legal repository (ai-governance-legal plugin) has a set question for the case where the team's playbook holds no position on one of the skill's listed contract terms. Claude asks: "Your playbook doesn't cover [term]. What's your default position, your acceptable fallback, and your automatic no? I'll add it to `~/.claude/plugins/config/claude-for-legal/ai-governance-legal/CLAUDE.md` so the next review is consistent." The answers then become part of the playbook file.